Support engineers at an accounting software vendor open dozens of short agent sessions a day, each asking a question about the same large codebase. The developer behind the tool worries that fetching that code every time will make startup slow, and is sketching a scheme to keep one long session alive and reuse it.

Claude Managed Agents already addresses repeat use. When a GitHub repo is attached as a `github_repository` session resource, it is cloned into the container during initialization, and the platform caches repositories. Later sessions that use the same repository start faster as a result.

So the developer can create a fresh session per question and put the same entry in `resources` every time: `type: 'github_repository'`, the repo's `url`, and an `authorization_token` holding a GitHub Personal Access Token with access to it.